**At what point do I parse a tool call that Claude is streaming? After every chunk, or at the end?**

Parse at the end of the block. Manual assembly of tool input on the Claude Messages API has three steps, each tied to a stream event:

1. When `content_block_start` arrives with `type: "tool_use"`, create an empty string: `input_json = ""`.
2. Whenever a `content_block_delta` has `type: "input_json_delta"`, extend the string: `input_json += event.delta.partial_json`.
3. When `content_block_stop` arrives, parse the accumulated string.

Step 3 needs error handling, since the string might not be valid JSON. Fine-grained tool streaming (`eager_input_streaming` set to `true`) skips server-side validation, and a response can also stop at `max_tokens` partway through a parameter. The three steps are identical with and without that field.